**Q: My stored conversation contains `role: "system"` messages, and my fallback is Claude Sonnet 5, which won't take them. Should I delete them from the history?**

Keep them in storage and filter them only when building that model's requests. Normally a Claude API harness sends identical `messages` to every model in a route, and this case is the one exception. For Claude Sonnet 5, or any model that does not accept mid-conversation `role: "system"` messages, omit those messages from the request and place the instructions and tools still in force in its top-level `system` and `tools`. When the conversation moves to a model that accepts them, send the full history again, system messages included. If a comparison of consecutive requests flags the switch and these messages are the only difference, that is not a finding.